Settings > Third-party Access > GitHub Apps is the location in a GitHub organization where an organization owner can inspect the Claude app, for organizations on GitHub Enterprise Cloud with Enterprise Managed Users (EMU). The owner can confirm two things there: that the Claude app has access to the repositories users need for Claude's GitHub integration, and that it has no pending permission requests.